`client.beta.organization.apps.project_tag_keys.list()` belongs to the Claude Enterprise project tags beta and returns the organization's active tag keys, the categories used to label claude.ai projects. In this Python SDK sample, the client reads the Admin API key from the `ANTHROPIC_API_KEY` environment variable:

```python
client = anthropic.Anthropic()

for tag_key in client.beta.organization.apps.project_tag_keys.list():
    print(f"{tag_key.key}: {tag_key.id}")
```

Tag keys arrive newest first. One response holds up to 20 of them unless you ask for more.